# Reviewer checklist: errors, bounds and unsafe code

Reviewers in a migration built on the Claude Code Migration Kit read the project's rulebook, made from `templates/RULEBOOK.md`, before touching code. This checklist gathers the template's rules on failure paths and markers.

- **Are the two kinds of error return kept apart?** Original code often uses one sentinel, such as NULL, None or -1, for both allocation failures and structural errors. The error-recovery rule says they must map to different target constructs. Allocation failure aborts the operation, while a structural error is recorded and the original's partial result is still returned.
- **Does each guard row state its kind?** In the inventory, the per-site table templated in `templates/inventory.tsv`, every guard row records `allocation-guard` or `precondition-guard`. The template reports that Run 2 merged the two kinds of return and got wrong error positions, and that the following rule sweep fixed three more sites that no test covered.
- **Does out-of-bounds indexing behave as it did before?** Whether the original raises, returns a sentinel or has undefined behavior, the translation should replicate it explicitly. Silently returning undefined where the original raises is what the template calls "a defect factory."
- **Is the escape hatch justified?** Translations that can't be expressed safely get one sanctioned outlet, and each use needs a comment of the form `// SAFETY: <why this is sound>`. Under the template's example, `unsafe` is permitted where the original was already unsafe, never to quiet the borrow checker on safe logic.
- **Are the markers spelled exactly?** Deferred decisions carry `TODO(port):`, `PERF(port):` or `BUG(port):`, and escape-hatch uses carry `SAFETY:`. Later steps draw their queue from these greppable strings, so the format must not vary.